Sending custom media into a Zoom meeting takes the same three steps whether the media is video, audio or a screen share. You write a class that implements the interface, you hand it over while joining or starting the meeting, and you let the SDK invoke your callbacks once sending can begin. The Zoom plugin's Windows Meeting SDK skill describes this common flow for all three send interfaces: `IZoomSDKShareSource`, `IZoomSDKVirtualAudioMicEvent` and `IZoomSDKVideoSource`.